**How requests to the Anthropic managed service differ from Claude API requests**

Claude Models on Google Cloud (Anthropic managed) takes requests that differ from Claude API requests in three ways. The base URL is scoped to a project and replaces `https://api.anthropic.com`. Authentication is an `Authorization: Bearer` header carrying a Google access token, and `x-api-key` should not be sent. The workspace ID is part of the URL, so leave out the `anthropic-workspace-id` header. The `AnthropicGoogleCloud` Python SDK client takes care of all three.